**I was going to paste our full `/.well-known/openid-configuration` link as the issuer in Claude Desktop on 3P. That's what it wants, right?**

Not quite. In the `inferenceIdpOidc` object (available since version 2.7032.0), `issuer` takes your identity provider's discovery URL with the `/.well-known/openid-configuration` part removed. It has to be an HTTPS issuer with OIDC discovery. Pay attention to the last character: if the `issuer` value inside the discovery document ends with a slash, end yours with a slash too.

There is an alternative to setting an issuer. Set both `authorizationUrl`, the HTTPS authorization endpoint, and `tokenUrl`, the HTTPS token endpoint. Claude Desktop on 3P uses that pair when no `issuer` is set.